Intuit Accountant Suite [Beta] is the offering that the Intuit QuickBooks listing on claude.com recommends for accountants. The listing, which otherwise describes the Intuit QuickBooks Plugin for Claude, gives the direction in one line: "Accountants: use Intuit Accountant Suite [Beta]." It follows that direction with the note "Available in the U.S. only."